A dashboard comparing spend with a cap in Claude Managed Agents needs the tokens used so far, the cost, and the limit. Token totals are cumulative. The cost is an `{amount, currency}` object named `list_cost`, rounded to the nearest cent. The limit appears as an echo of `budget` when the session has a budget, and not otherwise. All three come from the `session.usage` event.